Olu's Node service ran its agent through the company's LLM gateway, a proxy in front of the model provider, using variables exported on the server. After he passed one extra variable to the agent in code, the gateway settings stopped reaching it.

This follows from how the TypeScript Agent SDK handles the environment. The Claude Code process that it spawns inherits the parent environment by default, but setting `options.env` replaces that environment entirely. Spreading `process.env` into the object keeps the gateway variables:

```ts
const result = query({
  prompt: "...",
  options: {
    env: {
      ...process.env,
      ANTHROPIC_BASE_URL: "https://llm-gateway.example.com",
      ANTHROPIC_AUTH_TOKEN: process.env.GATEWAY_KEY,
    },
  },
})
```

The `...process.env` line carries over everything from the parent, and the two entries after it set the gateway address and token explicitly.